**How to bring Claude Enterprise activity into security operations tools**

The Claude Compliance API sends Claude activity to the dashboards and workflows that a security team already uses. These steps apply to Claude Enterprise organizations.

1. **Enable the API.** Ask the Primary Owner to turn on the Compliance API under Organization settings > API. Only the Primary Owner can enable it.
2. **Create an access key.** On the same page, click "+Create key" under Keys. The Primary Owner can create a key covering every linked organization, while Owners can create keys limited to their own organization.
3. **Pick the platform that fits your operations work.**
   - ReliaQuest brings Claude Enterprise activity data into its GreyMatter platform, where security and IT teams view activity logs to detect threats or unwanted behavior.
   - SentinelOne uses two products. Prompt Security scans every prompt and response against your policies and flags violations in real time. Singularity AI SIEM (security information and event management) correlates Claude activity across your security telemetry, which speeds investigation, detection, and response.
   - Rubrik Agent Cloud shows who is using Claude, lets teams review activity when needed, and flags risky behavior. With Rubrik SAGE, you create natural-language policies that route alerts to your security tools.
   - Reco ingests activity logs and conversation data to watch for AI security threats, posture risks, and identity anomalies. It detects MCP (Model Context Protocol) server abuse, permission escalations, and unauthorized access, and it maps violations to MITRE ATT&CK, OWASP LLM Top 10, and more.
4. **Connect the platform.** ReliaQuest and Rubrik each have a setup guide, and SentinelOne and Reco each publish further information about their integration.